# Troubleshooting: `audience` is empty but people can still open the artifact

**Symptom.** The latest `claude_artifact_sharing_updated` activity from the Compliance API feed (GET `/v1/compliance/activities`) shows `"audience": []`, yet colleagues can still view the artifact.

**Background.** This activity is written when an artifact's sharing settings are updated. It identifies the artifact with `claude_artifact_id` and the version with `claude_artifact_version_id`. The `audience` array describes the artifact's own sharing audience after the change, using entries of three types:

- `organization`: visible to the organization that owns the artifact.
- `users`: visible to an explicit allowlist of users.
- `anyone_with_link`: open to whoever has the link, anonymous viewers included, which means the artifact is shared to the open internet.

**Cause.** An empty array says only that the artifact itself is shared with none of those three audiences. People can still have access by other routes, such as the folder that contains the artifact or a folder higher up.

**What to check.**

1. Search the feed for `role_assignment_granted` and `role_assignment_revoked` activities on the containing folder and on the folders above it. Changes people make to a folder's sharing are recorded there.
2. Search for `claude_artifact_moved` to see whether the artifact was moved.
3. Search for `claude_artifact_folder_moved` to see whether one of its folders was moved.

**Fix for reports.** Label an empty `audience` as "no direct sharing audience" instead of "private", and combine it with folder role assignments and moves before stating who has access.